A mobile app agency hands bug tickets to an agent built on Claude Opus 4.8. The agent can search the repository, open files and run tests. At `medium` effort, its traces show few of those actions before it proposes a patch, and the team has started pasting files into the prompt by hand.

Changing the effort parameter addresses this more directly. Effort is the setting that tunes Claude's intelligence against token spend, and it also affects tool use. In agentic search and in coding, Claude Opus 4.8 shows substantially more tool usage at `high` or `xhigh`. For coding and agentic use cases, `xhigh` is also the recommended starting level, so the agency tries it first. Lower effort buys speed and lower cost, so the team weighs that trade when moving up, and it sets a large max output token budget, starting at 64k tokens, for `xhigh`.